A QA lead is asked what kinds of checks an agent-built project tracker was supposed to go through, and on which browsers. The Canopy build plan, the specification for a JIRA-like app in Anthropic's archived AWS re:Invent 2025 demo repository `riv2025-long-horizon-coding-agent-demo`, sets out a testing strategy with six parts.

Unit tests cover the filter parser, date utilities and calculations. Component tests exercise key UI components with Testing Library. Integration tests run full workflows with either Cypress or Playwright, and each integration test scenario is also tested manually. Cross-browser testing spans Chrome, Firefox, Safari and Edge. Finally, API integration tests check that data persists via Lambda and DynamoDB, the app's backend and database.